**`user.define_outcome` and other events refused at `requires_action`**

`user.define_outcome` gets a 400 when a Claude Managed Agents session is at `requires_action`, the stop reason of an idle session that waits on the client, and enabling async tools does not change that. It is one example of several requests that remain refused in that state. Another is a `user.message` combined with a `user.interrupt` in a single request, even though async tools let a `user.message` through at `requires_action` otherwise. Separately, a `user.message` sent while the session is at its budget is also answered with a 400.